**Do saving to and loading from Claude's prompt cache happen at the same spot in the prompt?**

Not necessarily, because the two follow different rules. A cache write happens at one kind of place only: a breakpoint, which is a block marked with `cache_control`. Unmarked positions ahead of it get no entry.

A cache read has more reach. The system first checks for a match at the breakpoint, then steps backward one block at a time through a lookback window of at most 20 positions. A hit at an earlier position still requires that a prior request wrote an entry exactly there. So a request marked on block 12 can read an entry at block 9, but only if some previous request had its breakpoint on block 9.